One workflow per Skill is the scope to aim for when a company first packages instructions for Claude. A Skill named `updating-crm-records` handles that job, while `querying-pipeline-data` and `formatting-sales-reports` handle theirs. Broad Skills that try to serve many purposes are discouraged at this point. Grouping waits until organization-wide patterns become visible, and then related Agent Skills are consolidated into role-based bundles.